**Every instruction followed, and the bucket test still fails**

Creating the bucket and roles precisely as instructed doesn't rule out a list of failed checks when you connect customer-owned storage for Enterprise Frontier Safeguards (EFS, beta). If most messages say a role "must have the setup template's trust policy" and the first opens with "Anthropic could not assume the verify role", inspect the names of your IAM roles first. Should **Test setup** report instead that Anthropic couldn't run the test, wait a few minutes and rerun it, then notify your Anthropic account team if the message keeps appearing.